Marisela is building an internal tool for her company's phone administrators, and she wants one place that lists every call Zoom offers for handling phone numbers, without clicking through page after page of documentation.

The Zoom plugin in Anthropic's `anthropics/knowledge-work-plugins` GitHub repository contains such a list. The plugin sits under `partner-built/zoom-plugin` and is a Claude plugin for planning, building and debugging Zoom integrations. Inside it, the file `skills/rest-api/references/number-management.md` is an endpoint inventory for the Zoom Number Management API, giving each operation's method, path, summary and operation ID.

The file mirrors the official Zoom API Hub OpenAPI document for this product area, which it names as canonical:

```
https://developers.zoom.us/api-hub/number-management/methods/endpoints.json
```

Marisela can scan the inventory to find an operation and open that JSON document when she wants Zoom's own version.